**Automation that must run while nobody is talking to Claude**

Some work has to happen when no conversation with Claude is open: an event fires and something acts on it, at any hour. Because that kind of automation lives on Zapier's side and continues to run and bill by itself, Anthropic's small-business plugin treats it as an exception with safeguards. Its build-connector skill has the owner hear about it explicitly during consent, holds off switching it on until a test run has passed, and labels it descriptively, such as "Claude: ServiceTrade open work orders" instead of "Zap 47," so it stays recognizable months on. This standing automation is a Zap.